A score of 2 from Anthropic's risk-grading moderation example means medium risk, because the prompt sent to the Claude API says so. That same prompt defines 0 as no risk, 1 as low risk and 3 as high risk. The instruction that introduces these values reads: "Assign a risk level based on your confidence that the user's message should be moderated based on the defined unsafe categories". The Python function that holds this prompt is `assess_risk_level`.

```python
def assess_risk_level(message, unsafe_categories):
```